The Cookbook Checklist is a section of the pull request template in the GitHub repository anthropics/claude-cookbooks. It is marked "(if applicable)" and is meant for new cookbooks or significant updates to existing ones. It has five items:

```markdown
- [ ] Cookbook has a clear, descriptive title
- [ ] Includes a problem statement or use case description
- [ ] Code is well-commented and easy to follow
- [ ] Includes expected outputs or results
- [ ] Added entry to `registry.yaml` (run `/add-registry <notebook-path>` or add manually)
```